# Support reply: where Claude Sonnet 5.6 offers progress updates

> *Customer question:* Our agent uses Claude Sonnet 5.5 on Amazon Bedrock's Messages API and shows progress updates. We want Claude Sonnet 5.6. Where can we run it and keep the status line?

Thanks for writing. Progress updates, the notes that Claude leaves between tool calls about what it found and what it does next, are in beta, and the supported models vary by platform.

Your current platform does not list Claude Sonnet 5.6 for this feature. Amazon Bedrock covers five models: Claude Fable 5.1, Mythos 5.1, Fable 5, Opus 5.5 and Sonnet 5.5. Claude Fable 5.2, Mythos 5.2 and Opus 5.6 are missing there along with Sonnet 5.6.

Amazon Bedrock (bedrock-runtime) does list it, together with Claude Fable 5.2, Mythos 5.2, Fable 5.1, Mythos 5.1, Fable 5, Opus 5.6, Opus 5.5 and Sonnet 5.5. On that platform, send `thinking-display-updates-2026-08-18` inside the `anthropic_beta` array of the request body, and keep `thinking.display` set to `"updates"`.

The same nine models are supported on the Claude API, on Claude Models on Google Cloud (both Anthropic managed and Google managed), and on Microsoft Foundry (hosted on Anthropic). Claude Platform on AWS also includes Claude Sonnet 5.6.

Microsoft Foundry (hosted on Azure) works for you too, although its list is the shortest of all: Claude Opus 5.5, Claude Sonnet 5.6 and Claude Sonnet 5.5. Check which Foundry hosting option you mean, because the Anthropic-hosted and Azure-hosted lists differ.

If you decide to postpone the upgrade, your present model is the portable choice. Claude Sonnet 5.5 and Claude Opus 5.5 are the only two models listed for progress updates on every supported platform.